# Decision guide: resume in a batch or on `/v1/messages`?

A Claude API turn that uses Resumable Messages (beta, header `resumption-2026-10-08`) can pause and hand back a resumption token. Both `/v1/messages` and the Message Batches API work with the feature, but the choice of where to send the token is constrained. Work through these questions.

**Where did the turn pause?** Resume it there. In a Message Batch, a single request can pause before Claude is done while the batch itself doesn't pause, and the place to continue that turn is a later batch. Carrying a turn from a batch to `/v1/messages`, or from `/v1/messages` to a batch, risks a `resumption_token_unusable` failure.

**Does the turn set `fallbacks` or `speed`?** Then moving it to a batch is ruled out.

**Is the token an `available_on_other_model` token?** A refusal on `/v1/messages` can produce one so that another model can retry. Only `/v1/messages` is the right destination for it, because a batch won't accept it.

**Do you need to choose the server timeout?** Batch requests can't set `server_timeout_minutes`. When a batch request reaches the default server timeout, it might continue running where you expected a stop. Should it pause, resume it in the ordinary way.

| Situation | Send the token to |
| --- | --- |
| Paused in a batch | A new batch |
| Paused on `/v1/messages` | `/v1/messages` |
| Turn sets `fallbacks` or `speed` | Not a batch |
| `available_on_other_model` token | `/v1/messages` |